Rosa maintains a front-end codebase and asked Claude, in a Claude Code cloud session at claude.ai/code, to fix a component and then run the project's formatter. The formatter touched a stylesheet, but when she opened the diff view, the panel listing the session's changed files, the stylesheet was absent.

This gap can appear when the diff view compares against the base branch, which is its default comparison. Two cases cause it. If nothing has been pushed yet, the file list can leave out changes made by commands Claude ran, and a formatter is exactly such a command. If changes have already been pushed, the list can leave out anything changed after the most recent push.

The remedy is the same in both cases. Rosa sends a message asking Claude to commit and push, and the missing change is added to the list.